**Decision guide: MCP tool or MCP resource?**

An MCP server can get data to Claude through a tool that fetches it or through a resource. A resource is data, such as a document, that the server offers for people to select: Claude Code and the Claude app display the server's resources in a menu, and a person chooses one to attach to a message. Three questions help with the choice.

**Who should decide when the data is used?** With an MCP tool that fetches data, Claude decides when to call it. With a resource, the person decides by attaching it.

**Does the person know exactly what Claude needs?** If so, a resource fits better. Take someone arranging rooms for a spring workshop through an MCP server that books meeting rooms. They know that the workshop agenda, which lists each talk's start and end time, is the document that matters. They attach it and write "Book a room for each talk," and the agenda reaches Claude along with the request. The developers could have built a tool for fetching agendas, but the person can simply hand over the right one.

**May everyone who connects see the data?** Ask this before adding any resource. In the MCP Python SDK, a resource is a function that returns the data, with `@mcp.resource()` and an address above it. Unless that function checks who is asking, the resource should be added only if everyone able to connect to the MCP server is allowed to see what the function returns.